A city's pothole-reporting service sends messages to a Claude session from a PHP worker, wrapped in its own OpenTelemetry span (a timed step in a trace). The cleanup lines sit directly below the request, so whenever the request throws an exception they are skipped and the span is never ended.

With the Anthropic PHP SDK, the call belongs in `try` and the cleanup in `finally`. This example uses the beta sessions method `$client->beta->sessions->events->send(...)`:

```php
$scope = $span->activate();

try {
    $client->beta->sessions->events->send(
        $session->id,
        events: [
            [
                'type' => 'user.message',
                'content' => [['type' => 'text', 'text' => 'Group the new reports by street']],
            ],
        ],
    );
} finally {
    $scope->detach();
    $span->end();
}
```

Two cleanup calls run in a fixed order: `$scope->detach()` first, releasing the scope that `activate()` returned, then `$span->end()`. PHP executes `finally` whether the request succeeds or throws.